**Questions and Answers: Accounts and Access in the WeTransfer Plugin for Claude**

*Whose account holds the transfers?*
The user's. Each transfer that the WeTransfer plugin makes from a Claude conversation is created in the user's own WeTransfer account, and it can be found afterward in that account's transfer history.

*Which limits apply, and when does a transfer expire?*
Transfers follow whatever limits and expiry come with the user's WeTransfer plan. The plugin's listing in the Claude marketplace says users can send large files without bloating the conversation, and those transfers remain subject to the plan's limits like any other.

*What is the assistant allowed to do?*
According to the marketplace listing, the assistant only ever gets permission to send files on the user's behalf. The plugin offers one tool, which is named `send_files`.

*Does the assistant see the WeTransfer password?*
The listing states that it never does. The user signs in securely with a WeTransfer account, and the password is not seen by the assistant.

*How is access withdrawn?*
By disconnecting. The listing says the user can disconnect at any time, and doing so revokes access.

*What should a user check before relying on a transfer?*
Since the plugin works through the user's own account, the WeTransfer plan on that account is what determines the limits a transfer must fit and when it expires.